A travel startup wants an assistant that works through booking sites on a customer's behalf, checking dates and completing reservation forms. The whole job happens inside webpages. The team's code currently calls Claude Haiku 4.5 through the Messages API.

The browser use tool, identified as `browser_toolset_20260801`, is meant for tasks inside webpages. Claude Haiku 5.5 supports it and Claude Haiku 4.5 does not, so the team cannot add the tool while staying on its current model. On the Claude API, the switch starts with replacing `claude-haiku-4-5` or `claude-haiku-4-5-20251001` with the model ID `claude-haiku-5-5`.

The identifier is easy to confuse with `computer_toolset_20260801`, the toolset through which Claude Haiku 5.5 supports computer use. The two share a date suffix but are separate toolsets, and `browser_toolset_20260801` is the one that matches the startup's webpage tasks.